Amara builds a scheduling assistant for a dance studio. At present she looks up class availability herself and pastes it into each request, and she would like to learn how to connect Claude to the functions in her own code.

The "Tool use with Claude" module of the Claude Academy course "Building with the Claude API" is the fit. Following "Introducing tool use" and "Project overview", it teaches tool functions, tool schemas, handling message blocks and sending tool results. It continues with multi-turn conversations with tools, implementing multiple turns, using multiple tools and fine-grained tool calling. Its last two lessons are "The text edit tool" and "The web search tool".

Amara can work through these lessons in order and then take "Quiz on tool use with Claude", the 5-minute Quiz 4 of the course's 8.